A data engineer named Tomas does all his work in Ubuntu running inside Windows. After IT rolled out a policy for Claude Desktop, the app started refusing his sessions there. He found the relevant setting, wrote `false` for it at the per-user level, restarted, and saw no change.

On a device that has a Claude Desktop profile or policy, the app refuses sessions in Windows Subsystem for Linux (WSL) unless machine policy sets `disableWslSessions` to `false`. Machine policy means the `HKLM` part of the Windows registry. Claude Desktop ignores a per-user `false` for this key, which is why Tomas's edit did nothing.

The fix is for the administrator to set `disableWslSessions` to `false` in the `HKLM` policy. The refusal happens even when the policy leaves the local configuration in place, such as one that only controls updates.